**Troubleshooting: Empty Intents and Errors from a Claude Ticket Classifier (Python SDK)**

This entry covers a Python function that sends a support ticket to Claude through the Claude API and expects two tagged parts back: a one-sentence summary in `<summary>` tags and a category label, called the intent, in `<intent>` tags. The function handles the returned `message` as follows:

```python
if message.stop_reason == "refusal":
    raise RuntimeError("Claude declined to classify this ticket.")
summary_and_intent = next(
    (block.text for block in message.content if block.type == "text"), ""
)
intent_match = re.search(r"<intent>(.*?)</intent>", summary_and_intent, re.DOTALL)
intent = intent_match.group(1).strip() if intent_match else ""
```

**Symptom: the call raises "Claude declined to classify this ticket."** The response came back with `stop_reason` equal to `"refusal"`. The error is deliberate. A declined response contains no complete text to parse, so the check runs before any extraction and stops the function.

**Symptom: the intent is `""` and no error appeared.** Two fallbacks can produce this result. If `message.content` holds no block of type `text`, `next()` returns its default, the empty string, and the regular expression has nothing to search. If text exists but lacks a matching `<intent>…</intent>` pair, `re.search` finds no match and the conditional assigns `""`. Print `summary_and_intent` to see which case occurred.

**Symptom: the summary is empty while the intent is present.** The summary is extracted separately with the pattern `r"<summary>(.*?)</summary>"` and has its own empty-string fallback, so a missing `<summary>` tag affects only that value.

**Symptom: nothing is available until the call finishes.** This is expected. The request passes `stream=False` because both patterns are applied to the whole response at once.